Amara, a security consultant, goes through several fix reviews in a day and wants to know where each one states its result and how the problems are counted.

For the Claude Security plugin for Claude Code, the patch review brief sets the format. The reviewer ends its reply with one numbered line for each concrete attack path it finds, then a final line giving the count:

```
1 | <kind> | <the request and the code it reaches>
PATHS: <how many>
```

Each numbered line holds the number, a one-word kind (`opened`, `still_reachable` or `set_aside`), and the request together with the code it reaches. A route the reviewer examined and found closed is not an attack path, so it gets no line and adds nothing to the count. The count line is omitted only when the `STAGED` command is refused before the script runs.